"Command not found" is what a developer on a concert-ticketing chatbot sees right after compiling Claude Platform's command-line tool with his Go toolchain. The build finished without errors, yet typing `ant` does nothing.

Installing the `ant` CLI from source is a supported method, and it requires Go 1.26.11 or later:

```bash
go install github.com/anthropics/anthropic-cli/v2/cmd/ant@latest
```

`go install` writes the binary to `$(go env GOPATH)/bin`. His shell can't find `ant` when that directory is missing from `PATH`, and this line adds it:

```bash
export PATH="$PATH:$(go env GOPATH)/bin"
```

With the directory on `PATH`, `ant --version` prints the installed version. He can compare it with the newest release at github.com/anthropics/anthropic-cli/releases, because signing in to a Claude Console organization with the `org:admin` scope, which manages the whole organization, needs the latest version of the CLI.